**Removing the "Apply settings" prompt for a whole Claude for Government fleet**

*Q: We write the Claude for Government address under `HKEY_CURRENT_USER` for each person, and the help desk keeps getting calls about Claude Desktop's **Apply settings from your organization?** window. Can we get rid of it for everyone?*

A: Yes, by changing how the address is delivered. The prompt appears when the bootstrap address, which tells Claude Desktop where to reach Claude for Government, was typed into the app or set per user, and the user hasn't clicked **Allow** yet. Your `HKEY_CURRENT_USER` approach is the per-user case. To stop the prompt across the fleet, deliver the bootstrap address through machine-wide device management instead.